**Forty zeros, and I can't tell whose fault they are**

*My eval of a Claude-powered support bot shows 40 cases scoring 0. Is the prompt bad, or is something else going on?*

The score column alone can't tell you. A zero looks identical whether the model refused, the harness or serving layer threw an error, the case ran out of time, or the app gave a wrong answer. Each cause calls for different handling, so the eval runner (the script that runs and grades each case) should attach a failure class to every failed attempt. Use four classes: refusal, harness-or-serving error, timeout, and genuine failure. Record the class with the attempt itself. With those labels you can split the 40 by cause before deciding whether the prompt needs work.